A developer of a note-taking app lets Claude browse a user's notebook folder. Her code always tried to open the requested path as a file, so it failed when Claude asked about `notes/`.

With the text editor tool on Claude Platform, the `view` command covers both files and directories. It arrives as a `tool_use` content block:

```json
{
  "type": "tool_use",
  "id": "toolu_02B19r91rw91mr917835mr9",
  "name": "str_replace_based_edit_tool",
  "input": {
    "command": "view",
    "path": "notes/"
  }
}
```

Her application extracts the path, then either reads the file's contents or lists the directory's contents, depending on what the path points to. To hand the answer back, it continues the Messages API conversation with a new `user` message that contains a `tool_result` content block. Claude then has the listing or the text that it asked for.